**Finding the cause of a 400 when editing a Claude Tag Bundle Domain**

An HTTP 400 from the Claude API's beta Update Bundle Domain endpoint, which edits a network rule of a Claude Tag Bundle, may carry one of these codes: `domain_read_only`, `domain_limit_exceeded`, `credential_host_restricted`, `cmek_operation_unsupported`, `cmek_not_ruled_out`, `bundle_on_call`, or `bundle_attachment_not_supported`. General HTTP errors remain possible alongside them. Code that needs to distinguish these cases reads the value at `error.details.error_code` in the response body.